Old turn-scoped system messages are not something to tidy away on Claude Fable 5.1. These beta entries (`role: "system"` with `clear_at: "next_user_message"`, header `mid-conversation-system-clear-at-2026-08-21`) remain in `messages` after the Claude API clears them. Deleting one or rewriting its text is an edit to earlier turns, and it invalidates the thinking blocks that came after that entry. The correct handling leaves every earlier copy exactly as it was and appends a fresh copy on each turn.